**How an MCP client knows a structured result has the right shape**

A tool result in the Model Context Protocol (MCP) can carry structured data in a field named `structuredContent`. Checking that this data has the expected form is a job that the MCP specification assigns to the client, which should validate it against a schema supplied by the tool. Not every tool supplies one, since declaring it is optional. The schema that a tool declares for this purpose is its `outputSchema`.